**Q: Three APIs on my shortlist: Claude Enterprise Analytics, Claude Code Analytics, Compliance. How do I choose?**

Start from the question you're trying to answer. "How much did we use, and what did it cost?" belongs to the analytics family. The Claude Enterprise Analytics API and the Claude Code Analytics API both return aggregated usage and cost figures, aimed at IT, FinOps, and platform teams.

"What exactly happened?" belongs to the Compliance API. It returns per-event records for security, legal, and compliance teams. One Activity Feed record, for instance, has a `type` such as `claude_chat_created`, a `created_at` timestamp, and an `actor` object identifying the user.

So totals point to one of the two analytics APIs, and individual events point to the Compliance API. The two families use different keys and are provisioned separately.